Bypass permissions mode, "Automatically approve" mode, and "Skip all approvals" mode each let Claude act with fewer approvals from the member. In a Claude Enterprise organization with the HIPAA configuration, which puts local Claude Code and Cowork sessions under Anthropic's Business Associate Agreement (BAA), they differ. Bypass permissions mode, in the Claude Code terminal and the Code tab, is available unless managed settings turn it off. Cowork's "Automatically approve" mode stays off until an Owner enables it in **Organization settings > Capabilities**. The BAA covers those two. Cowork's "Skip all approvals" mode is not available.